`invalid_request_error` with HTTP status 400 is how Claude Managed Agents rejects a web tool domain list that violates the domain list rules. It occurs on agent create and update, and on session create and update when the request supplies `tools`. The message identifies the list and the entry's zero-based index, as in `allowed_domains.0: IP addresses are not supported...`, where `0` points to the first entry of `allowed_domains`.